**We never added recipients to our batch-jobs workspace on Claude Platform on AWS. When its spend limit trips, does the notice go nowhere?**

It still gets delivered. When a workspace spend limit stops requests, the notice goes to that workspace's **Email recipients**, which you set under **Workspace limits** on the Claude Console **Spend limits** page. A workspace that has no recipients falls back to your organization's **Email recipients**, and that is what happens in your case.

The email address used at AWS Marketplace sign-up also receives the notice, whether or not the workspace has its own list. To route the notice to the team that owns the workspace, add their addresses under **Workspace limits**.